**Installing Claude Desktop versions yourself on macOS**

Claude Desktop on macOS should be updated while it isn't running, when an organization in a third-party (3P) deployment installs new versions with its own tools. If the install lands on an open app, people should quit and reopen Claude Desktop soon afterward, or click **Relaunch to update** where it shows. That sidebar item appears when `disableAutoUpdates`, the key that stops automatic updates, is set. Until the person restarts the app in one of those ways, new windows and some features may fail, even while the window that is already open still works.